**Claude Code: `a hook changed this call's input after auto mode reviewed it`**

Some interactive terminal sessions and VS Code sessions of Claude Code use this wording when auto mode denies a tool call whose input a hook changed. When Claude repeats the call there, the repeat carries the mod's first change. A `tool.call` hook still runs on the repeated call, but any further change is dropped. You don't need to modify your mod, with one exception: when Claude tells you in its reply that auto mode couldn't check the call.